Reviewing a teammate's Claude Code settings, a cloud engineer sees the same directory listed twice in a sandbox deny list, once as `~/.aws` and once as `~/.aws/`. The teammate explains that he wasn't sure which spelling would match the directory, so he included both to be safe.

One entry is enough. In the `sandbox.filesystem` lists, which control the paths that Claude Code's sandboxed commands can read and write, Claude Code strips a trailing slash from a directory path. `~/.aws` and `~/.aws/` therefore match the same directory, the `.aws` folder in the home directory, since `~/` is relative to home. The engineer deletes the duplicate and keeps this in `settings.json`:

```json
{
  "sandbox": {
    "filesystem": {
      "denyRead": ["~/.aws"]
    }
  }
}
```